**Two kinds of trouble behind one alert**

A hotel chain's Go service has an agent analyze guest reviews. On any job error it starts waiting for the job's final event. Sometimes it waits forever, because no job ever began.

Claude Managed Agents (beta) uses `workflow_run.error` for two things: an error of a workflow run (the execution of a multi-agent program the agent wrote) and a start that the server refused. The event's `Error` holds a `Type` and a `Message`, and the message is safe to log.

Log it, then check `WorkflowRunID`. In Go, `""` (`null` in JSON) means no run started, so there's nothing to wait for. With a real ID, keep tracking the run until its `workflow_run.status_ended`, since the error event isn't the run's end. A run that ends in `error` gets `workflow_run.error` first, with the same error, so alert once rather than twice.